**To be thorough I'm enabling everything at once on our Claude API agent: caching, pre-warming, prefetching, subagents. More is better, right?**

No. On any given workload, most latency levers (changes that might shorten the wait) won't earn a place. Find where the wait is, then pick the levers that match it. A short list with reasons beats a complete one.

Your own four show why. Prompt caching suits a long prompt read on every call, but on a short prompt the gain in seconds can be too small to see. Pre-warming targets the first request after a quiet spell, is billed, and gains nothing under steady traffic. A prefetch can delay the first visible output. Subagents each read their own context, so cost can rise.